**Models that keep the Claude Code cache when effort changes**

Fable 5.1 and later, Opus 5.5 and later, Sonnet 5.5 and later, and Haiku 5.5 can hold on to the prompt cache when you change the effort level in Claude Code. With an API key or a Claude subscription, the cache stays intact by default and Claude Code applies the new level without a confirmation. Two conditions remove this benefit: setting `CLAUDE_CODE_DISABLE_EXPERIMENTAL_BETAS`, or belonging to an organization with a HIPAA configuration. In either case the request after the effort change gets no cache hits.